**Mythos + Resumable Messages on AWS: which version runs where?**

Only the two Bedrock offerings list Claude Mythos models for this beta, and their versions differ.

| AWS option | Mythos models listed |
| --- | --- |
| Amazon Bedrock | Claude Mythos 5.1, Claude Mythos 5 |
| Amazon Bedrock (bedrock-runtime) | Claude Mythos 5.2, Claude Mythos 5.1 |
| Claude Platform on AWS | None |

Claude Mythos 5.1 is the one version on both Bedrock lists. Resumable Messages, which let a single assistant turn continue over several requests using a resumption token, aren't available in AWS GovCloud on either Bedrock offering. On bedrock-runtime they work through InvokeModel and not through Converse.